CA renewal is not something the tunnel stack performs for an MCP tunnel in Claude Enterprise. The CA, or certificate authority, has an expiry date, and after that date requests through the tunnel fail. Replacing the CA in time is therefore the operator's job. When a leaked credential is part of the picture, look first at the guidance on when to respond to a leak, and begin the replacement after that.